**`CLAUDE_CODE_RETRY_WATCHDOG_MAX_SUBAGENT_MODEL_LIMIT_WAIT_MS`**

`CLAUDE_CODE_RETRY_WATCHDOG_MAX_SUBAGENT_MODEL_LIMIT_WAIT_MS` affects unattended retry mode in Claude Code. It lets that mode end a subagent's wait at some usage limits, where the subagent would otherwise sleep until the limits reset. The variable covers some usage limits, not all of them. Claude Code gained it in version 2.1.336, which was released on December 3, 2026.